Enabling the Compliance API at a Claude Enterprise parent organization starts activity recording for every linked organization under it. It also opens existing history in one case. A linked Claude Console organization with Enterprise Frontier Safeguards has been recording since it accepted the terms, and a key for the parent organization can now read that organization's activities, including the ones captured before the parent switched the API on.